# Comparison: The Four Zoom Video SDK Windows Sample Projects

The UI Integration Guide for the Zoom Video SDK on Windows, part of the partner-built Zoom plugin in anthropics/knowledge-work-plugins, covers four sample projects. All of them sit in the `videosdk-windows-dotnet-desktop-framework-quickstart` folder.

| Project | What it is |
|---|---|
| `ZoomVideoSDK.Win32` | Native Win32 with the Canvas API |
| `ZoomVideoSDK.Wrapper` | The shared C++/CLI bridge |
| `ZoomVideoSDK.WinForms` | C# WinForms with Raw Data |
| `ZoomVideoSDK.WPF` | C# WPF with BitmapSource |

With the Canvas API the SDK renders video itself, while with raw data the app does the rendering. The two C# projects reach the native SDK through the wrapper.

The guide's production quality review gave different advice to different projects. For `ZoomVideoSDK.Win32` and the C++/CLI Wrapper, it flagged audio connection timing. Those two set `sessionContext.audioOption.connect = true`, and the remedy, described by the review as following the Zoom docs, is to set `sessionContext.audioOption.connect = false` and call `startAudio()` once the `onSessionJoin` callback fires.

For `ZoomVideoSDK.WPF`, one recommendation concerned conversion speed. The sample produced a `BitmapSource` by encoding the frame as PNG through a `MemoryStream`. The guide suggests converting the `Bitmap` with `System.Windows.Interop.Imaging.CreateBitmapSourceFromHBitmap`, which it presents as the faster option.

On shutdown behavior the samples were alike. The review found that all of them correctly implemented resource cleanup in their form or window closing handlers.